Somewhere there must be an on switch, reasons the founder of a solar-installation quoting tool. She has a key ready in Google Cloud KMS, wants Claude Platform to use it, and has clicked through the Claude Console looking for a way to activate the option herself.

Customer-managed encryption keys (CMEK) are turned on for an organization by its Anthropic account team. Until that happens, the Claude Console doesn't show the **Encryption keys** section.

Before writing to the account team, she checks the other reasons for the section to be absent. She goes to the Data retention page and selects **Organization** from the dropdown menu at the top. If the section still isn't there, her role may not include it. When neither explains the gap, she asks the account team to turn CMEK on.